Becoming the place where people and AI agents work together seamlessly is monday.com's stated vision, and Anthropic and Claude have been "trusted partners" in realizing it. Going agent-first, by the same account, required rethinking at a fundamental level what the platform should do instead of merely adding AI to existing workflows, and it ranked among the most significant decisions the company has made. These views come from monday.com's chief product and technology officer, Daniel Lereya, in a claude.com article dated August 20, 2026.